**Glossary: credentials and checks on a self-hosted Managed Agents server**

These terms come up when an operator decides where self-hosted Claude Managed Agents keeps secrets and how outside systems trust an agent.

**`secret_store`.** A section of the server's settings file. Without it, the secrets of vault credentials sit in the server's database. With it, the secret of each new vault credential is written to your secret manager, and only a reference remains in the database.

**Prefix.** The start of every secret name that the server writes, reserved by you for the server. The server gets one identity, and its access is confined to this prefix. Azure Key Vault is the exception: an Azure role spans a whole key vault, so the deployment needs a dedicated key vault that uses Azure role-based access control.

**`iam/`.** A directory in the release archive with one access file for each supported secret manager.

**`validate-store`.** A `cma-server` command that creates a test secret under the prefix, reads it, and deletes it. The server isn't started. It belongs before the first start and after every policy change.

**Agent token.** A short-lived JWT that the server signs to name an agent on its MCP calls. It travels in `Authorization`, or in `Agent-Identity-Token` when a vault credential occupies `Authorization`.

**`check-gateway`.** A `cma-server` command that sends valid and invalid agent tokens to an MCP gateway. One run exercises one header: `Authorization`, unless `-agent-token-header` selects `Agent-Identity-Token`. No vault credential is sent, so a receiver that requires one to list tools fails every run and has to be tested in a session.

**Owner confirmation.** The way to learn that a receiver rejects a vault credential arriving with no agent token. Neither `check-gateway` nor a session shows this behavior.